How does a loop over `GET /v1/organizations/rbac_groups` or `GET /v1/organizations/rbac_roles` know when to stop? It watches for `null` in one response field. Until then, the field holds a cursor that should be copied exactly as received into the `page` parameter of the next Admin API request, with no IDs involved. On these Claude Enterprise lists that field is `next_page`.